**Q: Does my desktop automation bot need tool changes for Claude Sonnet 5.6? It uses an older computer use tool and connects to a couple of MCP servers.**

A: Yes, there are two things to check, and they apply from any starting Sonnet or Haiku model. First, if you're on an earlier version of the computer use tool, move to the computer use toolset. Second, if the API rejects one of your MCP servers, rename that server.

Watch your beta headers while you do this. On Claude Sonnet 5.6, sending `fine-grained-tool-streaming-2025-05-14` with a computer use or browser use toolset returns a 400 error. Its replacement is `eager_input_streaming: true`, set on each user-defined tool that needs it.